Devraj, an IT director at a construction group, is deciding who does what before site managers start labelling Claude projects with job codes. The accountant must see the spend figures, and a developer wants API access.

He's rolling out project tags, in beta on Claude Enterprise plans, where a tag is a reporting category like `cost_code`. Each task has its own role requirement:

- Creating tags and managing their values takes Primary Owner, Owner, or a custom role with Owner access.
- Setting a project's tags takes "Can edit" access to that project.
- Viewing spend by tag takes Primary Owner, Owner, or a custom role with Analytics view and Billing view access.
- Creating API keys takes the Primary Owner.

Site managers therefore need only edit access to their projects. The accountant can use a custom role with both view permissions, and the developer's key comes from the Primary Owner.